Claude usage bundles, prepaid and discounted usage credits for Pro, Max, Ultra, and Team plans, are purchased in four steps once usage credits are enabled:

1. Go to Settings > Usage (https://claude.ai/settings/usage).
2. Click "Buy usage."
3. Select a bundle size.
4. Confirm the purchase.

The discount is applied automatically at checkout.